Before launching a ticket-sales assistant, a platform engineer has to put a number on the dashboard: what share of input should be served from previously stored context, and will that also help speed?

That share is the cache hit rate for prompt caching, which reuses the matching start of an earlier request. Ali Shazal and Matthew Koen, authors of Anthropic's "A guide to the anatomy of effective commerce agents" (September 2, 2026), wrote that the best commerce deployments they had seen ran at 90–99% cache hit rates. They advise designing for that range from the start.

On speed, their experience was that cached token reads were around 1.5 to 2x faster at ~100k tokens, with relatively linear scaling as the token count grows. The engineer can set 90–99% as the design target and treat the speed figure as the authors' observation.